For Claude Opus 5.6, the eligibility check behind zero data retention (ZDR) is tied to a date. A Claude Platform company that offers ZDR to its own customers, known as end customers, looks at the first time it serves each one with ZDR on or after February 1, 2027. The end customer has to be eligible at that moment. Eligible means having a direct agreement with the company and meeting Anthropic's eligibility criteria.